**One struct in place of a hand-written schema**

Drone photographers use a scheduling app that asks Claude whether a shoot location looks flyable. The Go developer needs Claude to always name a city when it requests a forecast, and has started assembling nested maps that spell out property names, types and required lists.

The tool runner in the Anthropic Go SDK, a beta feature that runs the tool use loop automatically, removes that chore. A tool's input is described as an ordinary Go struct, and the JSON schema, which tells Claude what arguments the tool accepts, is generated from the struct's tags:

```go
type GetWeatherInput struct {
    City string `json:"city" jsonschema:"required,description=The city name"`
}
```

This field becomes a property called `city`, marked as required, with the description "The city name". Generation happens when a handler taking `GetWeatherInput` is passed to `toolrunner.NewBetaToolFromJSONSchema`.